Linked cloud accounts, which an organization sets up in Anthropic's Verification Portal, come in exactly three kinds: AWS accounts, Google Cloud projects and Azure subscriptions. The Verification Portal is where organizations request Anthropic's programs, such as the Cyber Verification Program. Each kind of link has its own fixed set of covered platforms inside the linked account, so the choice of what to link determines where an approved program can apply. A link grants no approval by itself, and the organization still needs to be approved for every program separately.